**Code review: a Python lookup table for Claude Fable 5.2 model IDs**

A pull request added this plain Python configuration for an application that deploys on several platforms:

```python
MODEL_ID = "claude-fable-5-2"  # same everywhere
RETIRES_ON = "2027-11-09"
```

The reviewer raised two problems.

The first is the comment "same everywhere." The string `claude-fable-5-2` is correct on five platforms: the Claude API, Microsoft Foundry, Claude Platform on AWS, and both the Google managed and Anthropic managed versions of Claude Models on Google Cloud. Amazon Bedrock (bedrock-runtime) is the exception and uses `global.anthropic.claude-fable-5-2`. Claude Platform on AWS and Amazon Bedrock are separate entries with different IDs, even though both names point to Amazon's cloud.

The second is the name `RETIRES_ON`. Claude Fable 5.2 was released on November 9, 2026 and has the status Active (latest). Its retirement will come no sooner than November 9, 2027, which makes that date a lower bound and not a scheduled shutdown.

The revised version:

```python
FABLE_5_2_IDS = {
    "claude_api": "claude-fable-5-2",
    "bedrock_runtime": "global.anthropic.claude-fable-5-2",
    "google_cloud_google_managed": "claude-fable-5-2",
    "google_cloud_anthropic_managed": "claude-fable-5-2",
    "microsoft_foundry": "claude-fable-5-2",
    "claude_platform_on_aws": "claude-fable-5-2",
}
EARLIEST_RETIREMENT = "2027-11-09"
```

The dictionary keys are the application's own labels. Only the values are platform identifiers.

The author then asked whether Claude Mythos 5.2 could be added as an interchangeable option, since it has the same capabilities, specifications and pricing as Claude Fable 5.2. The reviewer pointed out that Claude Mythos 5.2 is offered only to organizations verified through Anthropic's verification programs, such as the Cyber Verification Program. An organization asks for access by applying to the program that covers its use case or by contacting its account team.